**Q: I'm new to this, and "a million tokens" means nothing to me. When Anthropic gave Claude Sonnet 4 that much context, how much real material did it say would fit in one request?**

A: Anthropic offered two concrete yardsticks in its August 12, 2025 announcement. For software, it said Claude Sonnet 4's 1M token context window lets developers process entire codebases with over 75,000 lines of code in a single request. For reading and research, it said the window can handle dozens of research papers in a single request. Both figures are Anthropic's own illustrations of what 1 million tokens of context can hold.